**Adobe for Claude: what the plugin is**

Adobe for Claude is a plugin from Adobe that appears in the Claude marketplace under the tagline "Design, combine, and edit with Adobe pro tools". It places Adobe's creativity and productivity capabilities inside a Claude conversation. The capabilities span nine Adobe products: Acrobat, Photoshop, Lightroom, Illustrator, Firefly, Premiere, Adobe Express, InDesign, and Stock.

Work begins with a description. The user says what they want to make, or what they want to change in something that already exists. According to the marketplace listing, Adobe can then help turn ideas, images, videos, and documents into polished outputs. The listing gives four examples of that work: editing multiple photos, creating assets, editing and organizing PDFs, and resizing video.

Design work shows the pattern clearly. One of the plugin's key capabilities is creating and customizing designs, and it starts with templates. Adobe for Claude finds templates for marketing materials, proposals, invitations, and more. A template can then be changed in several ways: the user can personalize its text, replace its images, resize those images, and change its colors. Further refinement happens in a live editor. Someone preparing an invitation, for instance, could describe the event, look through the templates that the plugin finds, put in their own wording and picture, and adjust the result in that editor.